A reply from Claude that lists event types from Amplitude is the sign of a live connection, whichever way the admin authenticated: with an API key and secret key, or by signing in to Amplitude. To get that reply, post a request in a fresh thread:

```text
@Claude can you reach Amplitude? List a few of our event types.
```

The thread has to be in a channel where the admin turned on Claude Tag's Amplitude connector.